Hana runs the platform team at a manufacturer. One of her services is reachable only from the factory's internal network, and her team decided long ago to accept a known weakness in an old admin script. Neither fact appears in the code, so she re-explains both whenever a security report arrives.

Claude Security, in beta for users on Claude Enterprise plans, lets her add what the code can't show. Hana can tell Claude how the code is deployed, who can reach it, and which risks her team has accepted. Each project keeps this context in a threat model. Claude uses that threat model for two decisions: what to flag, and how to rate it. For Hana, that means recording the internal-only deployment and the accepted risk in the script as context for her project.